**Seven days no longer means a page size of seven**

A job that asked the legacy Claude Enterprise `usage_report` or `cost_report` for seven buckets got a week of daily data, because the bucket width defaulted to `1d` and the page size counted buckets. In the beta Usage and Cost Analytics API, `limit` counts rows, and there is no default width. Pagination cursors and the organization-level rate limit behave as before. To keep daily results, rename `bucket_width` and set it explicitly, along with `ending_at`: `time_bucket_width=1d`.